# Linked billing on Claude Platform: an overview

A developer who builds a product on the Claude API can let customers pay for the Claude usage inside it. Linked billing provides this: the customer pays through their own Claude organization. The customer links that organization to the developer's app one time. From that point the developer decides, for each individual Claude API request, which of the two parties pays.

## Where the feature sits

Linked billing belongs to Claude Platform OAuth, so the developer first registers an OAuth app for the product, and the feature operates through that app. Claude Platform OAuth is a Beta Service, meaning prerelease software. Its endpoints, parameters and behavior can change while the beta lasts, and it might not be suitable for production use.

## Who sends the requests

The developer's back end still makes the API calls. It sends a linked customer's requests as the app's operator service account, a non-human account that lives in the developer's Claude organization. No other account is able to bill linked customers.

## Who receives the charge

The back end marks the requests that the customer pays for. Anthropic charges those to the customer's organization and leaves them off the developer's bill. The prices applied are the customer's own rates, and the Linked Billing Beta Terms describe how customers are charged.

## Which products it suits

The feature fits a product whose users are mostly Claude Platform customers who already have a Claude organization. The developer has a prerequisite too: their own organization must pay Anthropic directly, either with prepaid credits or with invoiced billing.